# Worked example: Claude Tag on a Slack Enterprise Grid

Priya is an Owner of a Claude organization on the Enterprise plan. Her company's engineering workspace in Slack is connected to Claude Tag, the feature that lets people invoke Claude in Slack. The workspace belongs to a Slack Enterprise Grid, and no other Claude organization is paired on that Grid. The marketing workspace on the same Grid is unpaired, and it shares the channel #launch with engineering.

**Before any restriction.** Dana works in engineering and has no Claude account, yet she can mention Claude in #launch, because by default anyone in the connected workspace can invoke it in channels. Marco belongs to the marketing workspace. He can invoke Claude in #launch as well: with no other Claude organization paired on the Grid, people from unpaired workspaces gain that ability in a channel shared with the connected workspace.

**The change.** Priya wants Claude limited to certain roles. Under **Claude's access** she finds the **Slack** row on the **Channels** tab, opens the **Slack** page from it, and goes to **Advanced**. There she applies **Restrict to roles with Claude Tag access**.

**After the change.** Only members whose role grants the **Claude Tag in Slack** capability can use Claude. Marco is subject to the restriction even though he comes from another workspace, since it extends to people from unpaired workspaces in shared channels. Dana can't get around it by moving to a direct message, because the restriction governs DMs along with channels.